**When picking which Claude model to call from Ruby, does the SDK give me named constants I can reference?**

It does. The Anthropic SDK for Ruby has model constants under `Anthropic::Model`, and you can pass one as the `model` keyword argument of `messages.create`. An example is `Anthropic::Model::CLAUDE_OPUS_5_6`:

```ruby
require "bundler/setup"
require "anthropic"

anthropic = Anthropic::Client.new

message = anthropic.messages.create(
  max_tokens: 1024,
  messages: [{role: "user", content: "Hello, Claude"}],
  model: Anthropic::Model::CLAUDE_OPUS_5_6
)
```

The constant is written without quotation marks, since it is a Ruby constant and not a string literal. This client omits `api_key`, so it takes the key from the `ANTHROPIC_API_KEY` environment variable.